**Q: Can I hook up our EFS storage by myself in the Console, or do I need to pull in the people who run our cloud account?**

Bring your cloud team, since part of the work happens in your cloud account. To connect the bucket for offering Enterprise Frontier Safeguards (EFS) on Claude Platform, go to the Claude Console's Data retention page at platform.claude.com/data-controls/retention and select **Organization** at the top. Under **Storage destinations**, follow **Connect storage** together with them. The cloud-side work follows the setup for customer-owned storage. If you use a customer-managed key, which is optional, create and register it too. The bucket must be able to receive Transcripts (readable copies of prompts and responses) and Safety Cases.